Two hundred parents in a youth football league received a "match cancelled" text before the coordinator had seen the draft. The league's Java service fires its bulk-messaging function the moment its Claude agent asks for it.

That function is a custom tool in Claude Managed Agents, meaning the agent requests it and your own code carries it out. The handler skipped its first job, which is reading `evaluated_permission` on the `agent.custom_tool_use` event. Two values change what happens next:

- `ask`: the call has to be confirmed before the tool runs, so the texts wait until that confirmation is given.
- `deny`: the tool stays unrun, and the service sends no answer for that call at all.

Only once this check has passed does the service send the texts and report the outcome with `client.beta().sessions().events().send(...)`, in the Java SDK's beta namespace.